Aiko, an analyst at a logistics firm, asked Claude through the API for a shipment workbook. The reply describes the spreadsheet, yet nothing appeared on her disk, and she wonders where the file went.

With Claude Skills (beta packages of instructions and code, such as the `xlsx` Skill), the file is fetched in a separate step. The Claude Cookbook Skills tutorial of October 14, 2025, whose example uses `claude-sonnet-4-6` and the Anthropic Python SDK's `client.beta.messages.create()`, lays out the sequence:

1. Claude receives the request with the `xlsx` Skill loaded.
2. Claude creates the file using code execution.
3. The response carries a `file_id` for that file.
4. The developer downloads it with the Files API.

Aiko needs to take the `file_id` and retrieve the workbook. Downloading requires `files-api-2025-04-14` in the `betas` list, next to `code-execution-2025-08-25` and `skills-2025-10-02`.